**Q: We enabled Claude Design at claude.ai/design. Why can't my team use it inside regular chats?**

Those are two separate places with two separate settings. On Team and Enterprise plans, your team can reach Claude Design either in conversations and the Artifacts tab, where it comes through the Design template, or as standalone Claude Design at claude.ai/design.

Switching on the standalone version leaves the conversation version unchanged, and the reverse is also true. To use Claude Design in chats, the Design template has to be on; settings for artifacts, templates (Design included), design systems, and sharing are now kept together in one place. Standalone Claude Design at claude.ai/design is also closing, so plan with that in mind.